**What can a cross-organization audit key read in the other orgs?**

*I inherited an Enterprise Admin API key with `read:org_audit` that reaches all of our linked Claude Enterprise organizations. What can I pull from the sibling orgs with it?*

A key like yours can read two things across organizations that share a parent organization. It can read the Compliance API of every linked organization. It can also read the Plugins API, but only for those linked organizations that have access to the Plugins API.

All of this is read-only, because `read:org_audit` is a scope for security audits. The wide reach is a property of your particular key and shouldn't be assumed for others: a new key with `read:org_audit` reaches only the organization it's created in.